A session transcript in Claude Managed Agents stays stored until the developer deletes it, since each session is a stateful resource. Turning on event deltas, the beta option that streams preview text while the model generates, falls under the same data handling status as the rest of the product. That status is "not eligible" for zero data retention, or ZDR, apart from self-hosted Managed Agents covered by Legacy ZDR.